**Q: My language has a crypto library but nothing that picks the right key for an ID token. How do I work out which of Anthropic's keys to use?**

The token tells you. In an ID token from Sign in with Claude (in beta), the header has `alg`, the signing algorithm, and `kid`, the key that signed it. First fetch the keys from the `jwks_uri` listed in the discovery document. Check that `alg` is the **ID token signing algorithm** on your app's **Settings** tab in the Claude Console, accepting both ES256 and RS256 only during an algorithm switch. Then pick the key that matches the header on both `kid` and `alg`. Keys rotate, so refetch if nothing matches and reject the token if there's still no match. Finally, verify the signature with that key using your cryptography library.